A demo for a dental-insurance claims tool worked well in a developer's side project: while Claude reasoned, a brief line on screen told the user what was going on. She copied the HTTP setup into her employer's codebase, which runs under a HIPAA-enabled organization, and every Messages API call now comes back with status 400.

The copied setup sends the beta header `thinking-display-titles-2026-12-01`. That header belongs to thinking titles, the short status lines shown while Claude thinks. Titles aren't HIPAA eligible, and a request from a HIPAA-enabled organization that carries the header returns a 400 error.

Deleting the header from the request removes that cause of failure. Thinking, the reasoning Claude does before it answers, is HIPAA eligible on `/v1/messages`, so the `thinking` field can remain in the request.